A platform engineer at a logistics company is onboarding a dozen new developers next week. She wants each of them to open Claude Code on their first morning and find the team's tool connections already in place, without following a setup document or copying configuration from a colleague.

Claude Code has a managed setting for this called `managedMcpServers`. A managed setting is one the organization controls, and this one lets it provide MCP servers to every Claude Code user at once. The servers it supplies can be HTTP or SSE servers, and everyone receives the same set from day one. Instead of each developer adding servers by hand, she defines them once in `managedMcpServers`, and every Claude Code user in the organization, including the new hires, gets them.